The pull request review crew in anthropics/claude-quickstarts decides how many people must approve a pull request, and a later push never lowers that number. A push therefore cannot undo a count that an earlier review asked for. Force pushes are an exception: they start the count again. An author who force-pushes can have the changes reviewed afresh until a run comes back clean, and the crew's hard gate does not close that gap either.